**Q: I'm new to Dagster+ and just found the Dagster+ MCP plugin. Which of its tools would Claude have for looking up assets?**

Dagster+ MCP, a Claude marketplace plugin that connects Claude to your Dagster+ deployment, lists five tools for assets:

```
get_asset
get_assets
get_asset_location
get_assets_locations
list_asset_checks
```

The first four come in singular and plural pairs. `get_asset` goes with `get_assets`, and `get_asset_location` goes with `get_assets_locations`, in which both nouns are plural. The fifth tool, `list_asset_checks`, is named for asset checks. Other tools in the plugin also have "asset" in their names, including the metrics tools `get_asset_metrics` and `get_asset_selection_metrics` and the launch tool `launch_asset_run`.